Making someone an Owner in a Claude Enterprise organization means custom roles no longer govern them, because Owners take their permissions straight from the built-in role. An organization that wants a person to have full admin access while group-assigned custom roles still decide their capabilities, connectors, and models can use a beta custom role permission called Owner access. It equals the Owner role's admin permissions and does not extend to Primary Owner. It works only for a user set to "Custom" who belongs to a group assigned to that role.